For months, a property-management tool has written the landlord's name into the prompt text so that the team can tell whose traffic is whose. Its developer now wants Claude requests properly attributed to each landlord. The tool runs on Claude Platform on AWS, and a second deployment is planned on Claude Models on Google Cloud (Anthropic managed).

User profiles handle this: each end customer has a profile with an ID, and the request carries that ID. On both platforms the ID travels in the `anthropic-user-profile-id` header:

```
anthropic-user-profile-id: uprof_011CZkZCu8hGbp5mYRQgUmz9
```

With an Anthropic SDK, the developer doesn't write the header by hand. Passing the ID in the SDK's user profile argument sets it. This placement should not be carried over to Amazon Bedrock, which is a different platform from Claude Platform on AWS and takes the ID in a top-level `user_profile_id` body field.